Enterprise Frontier Safeguards (EFS) on Amazon Bedrock doesn't make the Cyber Verification Program available by itself. EFS is the beta offering that keeps stored prompts and responses in an organization's own cloud account. To use the program on Amazon Bedrock, the organization needs a data retention exemption that covers it, meaning Anthropic's authorization to use Claude Fable or Claude Mythos models under Legacy ZDR.